When Claude asks to see a page, an online-gallery checker saves a PNG to disk and replies with the text "saved to shot1.png". Claude never gets the picture, so it can't judge whether the paintings are displayed properly.

In the browser use tool (`browser_toolset_20260801`), the `screenshot` member tool is answered with an image block rather than text. The executor, the application code driving the browser, captures the viewport and returns a content list holding the PNG as base64 data. In Python, where `png_base64` is that encoded capture:

```python
def screenshot_content(png_base64):
    return [
        {
            "type": "image",
            "source": {
                "type": "base64",
                "media_type": "image/png",
                "data": png_base64,
            },
        }
    ]
```

That list becomes the `content` of the `tool_result`, which also carries the call's `tool_use_id` and `"toolset_name": "browser"`.